**A new intermediate server isn't being used yet**

A research lab decides that its GPU machine should be reached through a gateway machine. Mei, a graduate student, gives the GPU machine a jump host (a server that the connection passes through) while Claude Desktop stays open on her Windows PC. Her connections still go straight to the GPU machine.

The cause is the SSH client. Her PC had reached that host only with Claude Desktop's built-in client, so the host was kept on it. A kept host that is given a jump host moves to the OpenSSH client, but only at its first connection after the user quits and reopens Claude Desktop. Until then, the built-in client connects without the jump host. Mei quits the app, reopens it and connects again.